A paralegal looking after a company's trademark registrations is afraid that a filing date will slip past while she is busy with other matters. She wants something that keeps watch without her having to remember to ask.

In the IP Counsel Plugin from Anthropic's claude-for-legal repository, that job belongs to the `ip-renewal-watcher` agent. Unlike the plugin's commands, which run when invoked, an agent runs on a schedule. This one tracks the portfolio register, the record of the practice's registrations, and surfaces upcoming renewal deadlines at the cadence the user chooses. Its default cadence is weekly. On each run it computes what is due in the next 90 days, covering renewals, affidavits and maintenance, and posts a ranked deadline report. For an on-demand look, she can also run `/ip-legal:portfolio`.